**Plan approval in Claude Code ends plan mode**

Approving a plan in Claude Code does two things: it exits plan mode, the permission mode for researching and proposing changes, and it switches the session to the permission mode that the chosen approve option describes. Claude then starts editing. Choosing **Yes, and use auto mode** moves the session into auto mode, for example, while **Yes, manually approve edits** has you review each edit individually. Only **No, keep planning** leaves the session in plan mode.